**Since Claude reads our slide master, I assume I can skip the brand check and send the deck. True?**

That assumption goes too far. Claude for PowerPoint reads the slide master, layouts, fonts, and color scheme in your deck, and it aims to maintain template compliance without introducing off-brand elements. An aim is not a guarantee, so two checks remain yours. Always review the changes Claude made before you finalize the work, and verify that the output matches your organization's brand guidelines. The review matters especially for client work, because the add-in is not recommended for final client deliverables without human review.